After building a fitness-class app on Zoom Video SDK, Marco copies live-media handling from a colleague's Zoom Meetings project. That code listens for `meeting.rtms_started` and reads `meeting_uuid`, and he wonders whether those names suit his app. According to the Zoom plugin's zoom-rtms skill in the anthropics/knowledge-work-plugins repository, both names are different for his product. Zoom Realtime Media Streams (RTMS) for Zoom Video SDK uses the webhook event `session.rtms_started`, and its payload uses `session_id` rather than `meeting_uuid`.

Marco makes two edits. He subscribes to `session.rtms_started`, along with `session.rtms_stopped`, which the skill's Video SDK setup also lists. He then reads `session_id` from the payload wherever the copied code read `meeting_uuid`. The skill notes that the same swap applies to signature generation, where Video SDK uses `session_id` in place of `meetingUuid`. Payload details are in `references/webhooks.md`.